Whether a layout runs in one dimension or two decides which CSS method fits it. If cards only need to wrap naturally as the available width changes, the layout is one-dimensional and flexbox excels there. If cards have to line up along rows and columns together, or fill the free space automatically through `auto-fit` and `minmax()`, the layout is two-dimensional and CSS Grid is the better option. Anthropic gives this guidance in the FAQ of its October 10, 2025 article "Build responsive web layouts".